**Q: Our Claude support bot fails the eval cases about "blender warranty" and "kettle refund." I'm drafting a prompt rule that mentions both. Any objection?**

Yes: that rule memorizes. The hill-climbing principle is "generalize, don't memorize," meaning a prompt change describes the failure behavior and leaves out the failure content. Pasting specific nouns or phrases from train cases (the ones you read while iterating) into the prompt is the fastest route to an overfit change, which helps train and does nothing for held-out cases.

Ask what the bot does wrong in both transcripts. If it answers before confirming which product the customer means, write a rule about confirming the product, with no blender or kettle in it.